An LLM gateway is a service that sits between Claude Code and the model provider and forwards Claude Code's model requests. An organization that already runs such a gateway product can route Claude Code through it rather than using Claude apps gateway. Any gateway works as long as it exposes an API format that Claude Code supports. Anthropic doesn't endorse, maintain, or audit third-party gateway products, and it doesn't support routing Claude Code to non-Claude models through any gateway.